**Q: Which headers go on a Compliance API call for effective organization settings? I have an organization UUID and a key, and that's all.**

Two headers are involved. Put a Compliance Access Key in `x-api-key` and send `anthropic-version: 2026-10-21`. The key must hold the `read:compliance_org_data` scope, and a key without that scope gets 403 Forbidden. With the key stored in an environment variable, the call for a linked organization looks like this:

```bash
curl --fail-with-body -sS \
  "https://api.anthropic.com/v1/compliance/organizations/91012d09-e48b-438e-a489-1bebfd8fa6f9/settings" \
  -H "x-api-key: $ANTHROPIC_COMPLIANCE_ACCESS_KEY" \
  -H "anthropic-version: 2026-10-21"
```

Swap in your own organization's UUID. Check the key type as well: Compliance Access Keys begin with `sk-ant-api01-`, whereas an Admin API key (`sk-ant-admin01-...`) also returns 403 Forbidden here.